On a Team or Enterprise plan, you may find that Claude offers no way to make a Slides deck anywhere. Turning the feature on is a task for an owner of your organization. The place where that owner enables Claude Slides is the Artifacts area of the organization's settings, reached through Organization settings > Artifacts.